**My plan says "Skill changed outside Terraform". What does that mean, and where's the diff?**

Someone published a new version of your skill without going through Terraform. The Anthropic Terraform provider raises that warning on the next plan for the affected `anthropic_skill`, the resource that publishes a folder of files as a skill.

There is no file diff to look at, because the plan can't show what changed inside the skill's files. It proposes publishing the files declared in your configuration as another new version, and the next apply carries that out. An agent that lists the skill in `skills` with no `version` uses the latest version, so after the apply it uses your declared files again.